A full re-sync of Google Workspace SCIM provisioning to Claude is required after an attribute mapping changes or after someone's primary email changes, because an incremental sync does not update existing records. On Claude Enterprise plans and Console organizations using SCIM provisioning, an admin triggers it in the app's Auto-provisioning settings by temporarily suspending provisioning and then re-enabling it. Alternatively, removing and re-adding affected people from the app assignment forces their individual records to re-provision. Before asking anyone to retry, the admin monitors the provisioning logs for errors and confirms that emails now match the SAML format.